**How do I turn off dynamic filtering in Claude web search?**

*On `web_search_20260209`. Need the setting that disables dynamic filtering, and why it matters for retention.*

Set this on the tool:

```json
"allowed_callers": ["direct"]
```

The web search tool (`/v1/messages` with `web_search`) is eligible for zero data retention (ZDR) and HIPAA readiness in the Claude Messages API, with real-time results returned in the API response. Versions from `web_search_20260209` onward use dynamic filtering, which relies on code execution. By default, therefore, they are not eligible for Legacy ZDR, Enterprise Frontier Safeguards ZDR (in beta) or HIPAA readiness. Don't rely on the API to block the default configuration. Under Legacy ZDR, a Covered Model (30-day retention by default) also requires that your organization qualify.